**`FOLLOW_UP_REVIEW_SCHEMA`**

`FOLLOW_UP_REVIEW_SCHEMA` shapes the follow-up reply in the Claude Cookbook scheduled repository reviewer (Python Claude Agent SDK). It adds `previous_review_id`, `previous_finding_ids` and `resolved`, the last listing previous finding ids that no longer apply. It is merged from `FIRST_REVIEW_SCHEMA`, the baseline schema requiring `review_id`, `verdict` and `findings`, so the two cannot drift apart.

```python
CONTINUITY_PROPERTIES = {
    "previous_review_id": {"type": "string"},
    "previous_finding_ids": {"type": "array", "items": {"type": "string"}},
    "resolved": {"type": "array", "items": {"type": "string"}},
}
FOLLOW_UP_REVIEW_SCHEMA = FIRST_REVIEW_SCHEMA | {
    "properties": FIRST_REVIEW_SCHEMA["properties"] | CONTINUITY_PROPERTIES,
    "required": [*FIRST_REVIEW_SCHEMA["required"], *CONTINUITY_PROPERTIES.keys()],
}
```